Ingrid thought she had locked down her publishing house's LLM gateway: one rule let through anything starting with `/v1/messages`, and another rejected every request without a token. In testing, `/v1/messages/batches` passed straight through, while the browser's preflight requests were refused.

Both rules need fixing for the Claude Office add-ins (Claude for M365). A route that matches only the start of a path also forwards the paths beneath it. To restrict users' tokens to the add-in's required endpoints, she matches each endpoint's full path, including the part of `gateway_url` that comes before it, such as `/bedrock`. Only the parts in braces, like `{model-id}`, vary:

```
POST /bedrock/model/{model-id}/invoke
```

The gateway must also keep answering the browser's `OPTIONS` preflight, the CORS check, on each of those paths. The browser sends that request without the token.